If an observability platform shows no trace data for Claude API calls made from a Java application, one thing to check is the condition for tracing in the Anthropic Java SDK. The SDK emits one span per request that it sends when the application has registered an OpenTelemetry tracer provider. That registration is the application's job.